An escape-room booking company has widened its GitHub Actions access to the Claude API so that one rule covers several workspaces. A developer copying the job to a new workflow asks which settings it needs and whether the workspace line can be dropped.

Workload Identity Federation (WIF) exchanges GitHub's identity token for an Anthropic access token, and the SDK takes its configuration from the job's `env`:

```yaml
env:
  ANTHROPIC_FEDERATION_RULE_ID: fdrl_...
  ANTHROPIC_ORGANIZATION_ID: 00000000-0000-0000-0000-000000000000
  ANTHROPIC_SERVICE_ACCOUNT_ID: svac_...
  ANTHROPIC_WORKSPACE_ID: wrkspc_...
  ANTHROPIC_IDENTITY_TOKEN_FILE: /tmp/gha-jwt
```

Four of the five are IDs. The federation rule, which determines the workflow runs that can authenticate, has an ID starting with `fdrl_`. The service account ID starts with `svac_`, the workspace ID with `wrkspc_`, and the organization ID is in UUID format. The fifth variable is the path of the file holding GitHub's token.

The workspace line stays: `ANTHROPIC_WORKSPACE_ID` is required when the federation rule covers multiple workspaces.